**`prompt` and `agent` hooks in Claude Code**

A `prompt` or `agent` hook is a Claude Code hook that asks another model to make the decision at a fixed point in Claude's loop. Because a model is doing the judging, the result isn't deterministic, so these two types can't guarantee that a rule is applied. For enforcement, choose one of the other hook types: `command` (a shell command), `http` (a POST to an HTTP endpoint) or `mcp_tool` (a tool call on one of your MCP servers).